A developer at a real estate agency already has a working token that her scheduling script uses to call Zoom's API. When she adds an embedded meeting for virtual house tours, she passes that same token as the join credential and asks Claude, with the Zoom plugin installed, why it does not work.

Zoom REST API OAuth tokens are not Meeting SDK signatures, and neither are Zoom Marketplace JWT app-type tokens. The plugin's Meeting SDK Signature Playbook tells Claude to stop and clarify this when a developer is mixing those tokens in. What she needs for the Zoom Meeting SDK is a separate signature, generated server-side only, whose payload typically has fields like `sdkKey`, `mn` (meeting number), `role`, `iat`, `exp` and `tokenExp`. The SDK Secret used for it must never be shipped to the browser or app.